Every few minutes, a vending-machine operator's agent runs the same script on one telemetry page, and the route manager wants to approve it once without approving every future script.

Anthropic's `confirm` example for the SDK browser toolset (beta, Python and TypeScript, models including `claude-opus-5`) remembers approvals narrowly. Inside the callable, `name` is the member, `page` the tab's URL, `detail` the escaped input, `granted` a set, and `ask_user()` the developer's prompt function:

```python
if page is None or urlsplit(page).scheme not in ("http", "https"):
    return ask_user(question)
key = (name, page, detail)
if key not in granted and ask_user(question):
    granted.add(key)
return key in granted
```

TypeScript builds the key as the string `` `${name} ${page} ${detail}` ``. A yes covers only that exact input on that page, so an edited script prompts again. Tabs with no URL or a scheme other than `http` or `https` have no web origin and prompt every time.